Testers of Nadia's payroll-report server complain that after they submit a missing value, the client cannot tell whether it arrived. Her Model Context Protocol (MCP) server reads the answer and sends nothing back.

Under MCP proposal SEP-2322 (created 2026-02-03), a server should acknowledge `tasks/input_response`, the request carrying a task's input, with a JSON-RPC response. A successfully received message gets a `JSONRPCResultResponse` that includes the `taskId`:

```json
{
  "id": 4,
  "jsonrpc": "2.0",
  "result": {
    "_meta": {
      "io.modelcontextprotocol/related-task": {
        "taskId": "echo_dc792e24-01b5-4c0a-abcb-0559848ca3c5"
      }
    }
  }
}
```

If an error occurs, the server sends a `JSONRPCErrorResponse` instead. Once the input is received, Nadia's server can complete the task with it, and the status changes to working. SEP-2322 is Final and preserved as a historical record, and the current MCP specification is authoritative.